A backend developer whose contract ends next month spends much of her working day in Claude. She wants to look at open positions from that same chat window, and she wants roles that employers are currently hiring for.

The Claude Marketplace has a listing that fits this need. It is called Dice, it sits at claude.com/marketplace/plugins/dice, and its tagline reads "Find active tech jobs on Dice." The integration gives access to Dice's database of active tech jobs through conversational AI search, meaning a search carried out by chatting. Because the database holds active jobs and the search happens within Claude, it covers both of her requirements.

To get started, she opens the listing page and uses its "Add to Claude" link, which opens in a new tab. She can then narrow down her job search inside Claude.